A veterinary clinic's software vendor plans a separate conversion service so that Claude can read lab-result PDFs and produce take-home care sheets. The container behind Claude's code execution tool already has libraries for this. For PDF work it pre-installs pypdf, pdfplumber, pypdfium2, pdf2image, pdfkit, tabula-py, reportlab[pycairo] and Img2pdf. Other file-processing libraries include openpyxl, xlsxwriter, xlrd, python-docx, python-pptx, pyarrow and pillow. Enabling the tool takes one entry in the request's `tools` list:

```json
{
  "type": "code_execution_20250825",
  "name": "code_execution"
}
```

The vendor should plan around the pre-installed set, since the container has no internet access and Claude can't install more packages at runtime. To receive a finished care sheet, the prompt asks Claude to copy it into `$OUTPUT_DIR`, the directory whose files are returned as `file_id` entries.